**Q: Canopy pagination is zero-indexed and defaults to 20 results a page, right?**

No on both counts. In the Canopy build plan, the app specification in Anthropic's archived riv2025-long-horizon-coding-agent-demo repository, the Zod `PaginationSchema` starts `page` at 1: it is an integer with a minimum of 1 and a default of 1. The `limit` is an integer from 1 to 100 and defaults to 50. Sorting uses an optional `sortBy` string and a `sortOrder` of `'asc'` or `'desc'`, with `'desc'` as the default.

```typescript
export const PaginationSchema = z.object({
  page: z.number().int().min(1).default(1),
  limit: z.number().int().min(1).max(100).default(50),
  sortBy: z.string().optional(),
  sortOrder: z.enum(['asc', 'desc']).default('desc'),
});
```

The default of 20 belongs to Canopy's separate `SearchQuerySchema`.